Moving between a PHP backend and a TypeScript service that both call Claude Platform on AWS requires learning only one set of option names. In either language the region goes in `awsRegion`, a named AWS profile in `awsProfile`, an access key and secret in `awsAccessKey` and `awsSecretAccessKey`, and an API key in `apiKey`. The beta clients themselves have different names. Running `composer require anthropic-ai/sdk aws/aws-sdk-php` sets up PHP's `Anthropic\Aws\Client`, while `npm install @anthropic-ai/aws-sdk` provides TypeScript's `AnthropicAws`.